A hobbyist making a recipe app wants his coding session to keep going until the whole feature list is done. He has no wish to write scripts or configure anything first.

Claude Code's built-in `/goal` command is a one-line completion checker suited to that. He states the condition once:

```
/goal every feature in PROGRESS.md is implemented, committed, and its tests pass
```

After every turn, a separate fast model checks the condition and keeps the session going until it is met. No contract file or hooks are needed. The command works the same in interactive Claude Code, in `claude -p` and in Remote Control.

The README of anthropics/cwc-long-running-agents presents `/goal` as one of two ways to keep a build, evaluate and rebuild cycle going. It works with or without that repository's primitives, so he can use it alone.